**Timeline: from the last round to a refined proof in `/math-proof:siege`**

This sequence follows the judge sub-agent of the `siege` skill (math-proof Claude Code plugin) through its draft step and refine steps. DIR is the run directory.

**Rounds conclude.** The judge is given the DRAFT BRIEF.

**Draft step.** The judge produces `DIR/proof.md`. It sets out the full argument for the strongest route to the goal, adds a short note on each other route worth recording, and states honestly anything that remains a gap. If a few targeted deep-reasoning queries would settle a load-bearing point, it may write them as the next unused `DIR/extra_q{k}.md` files, up to 3, and mention them in its reply.

**refine_2.** In runs that include revision passes, this is the first refine step. Under the REFINE BRIEF the aim is a strictly better proof.md: the judge re-derives the weakest steps, searches for errors the way a hostile referee would, and runs python3 on every concrete computational claim it depends on. Before rewriting proof.md in full, it saves the incoming draft as `DIR/judge/refine_2_previous_proof.md`, following the pattern `DIR/judge/{S}_previous_proof.md` with {S} as the step name. It then rewrites `DIR/notes.md` and replies in fewer than 150 words.

**refine_3 and onward.** The steps continue in numerical order under the same brief, each saving the draft it received under its own step name.

**The query ceiling.** Every refine step has the same allowance of at most 3 extra queries, which it must also declare in its reply. Once `DIR/extra_q10.md` exists, neither a draft nor a refine step may write another.